# Checklist: tidying the MCP servers configured in Claude Code

Model Context Protocol (MCP) servers give Claude Code access to your tools, databases, and APIs. This checklist helps you review the ones you have configured and retire those you no longer use.

- **Take inventory.** Run `claude mcp list` in your shell to list configured servers. Inside a Claude Code session, `/mcp` shows server status.
- **Inspect anything unfamiliar.** `claude mcp get <name>` prints the details of a single server.
- **Recognize servers that are switched off.** The status `⊘ Disabled for this project (re-enable via /mcp)` means the server is named in the project's `disabledMcpServers` list. If you still want it, turn it on again from the `/mcp` panel.
- **Decide about tokens before removing a remote server.** Removal makes Claude Code delete the OAuth tokens and client registration it stored for that server. The authorization server that issued the tokens doesn't revoke them as a result of the removal.
- **Log out first if you want revocation.** Where the authorization server supports revocation, `claude mcp logout <name>` revokes the tokens. Run it in your shell ahead of the remove command.
- **Remove the server.** `claude mcp remove <name>` takes it out of your configuration.

For a remote server named `notion`, the sequence looks like this:

```bash
claude mcp get notion
claude mcp logout notion
claude mcp remove notion
claude mcp list
```

The final `claude mcp list` shows the servers that remain, each with its status.